**How many MCP implementations sent standalone server requests**

Only one repository on GitHub departed from the practice of tying Model Context Protocol (MCP) server requests to a client request, and it was a contrived scenario belonging to the proposal's own author. Every other implementation found in the scan already followed the pattern. That finding was reported in SEP-2260, created 2026-02-16, as evidence that request association matched what developers were doing.